**Choosing a text size for an MCP App in Claude**

Text at 12px, 14px, or 16px pairs with a line height of 1.4 in the style variables (CSS custom properties) that Claude's host client gives to MCP Apps, its in-conversation interactive interfaces. Text at 20px pairs with a tighter 1.25. In ascending order, those sizes come from `font-text-xs-size`, `font-text-sm-size`, `font-text-md-size`, and `font-text-lg-size`, and the line heights come from names like `font-text-lg-line-height`.

```css
.card {
  font-size: var(--font-text-lg-size);
  line-height: var(--font-text-lg-line-height);
}
```